In memory only, encrypted under a key the server manages, never placed in durable storage, and gone within 1 hour of last use: this is how the Claude Messages API treats the conversation, system prompt and tools that it holds between turns. The 1-hour limit applies whatever expiry the API assigned to the thread. The feature in question, message threads (beta), is classed as not eligible for zero data retention (ZDR). Using it does not affect your use of other features that are ZDR eligible.